Too many choices overwhelm the person answering, so the suggested count is two to four per question, with related ones grouped together. A user whose answer is not listed can still supply it, because "Other" is added automatically. These points concern the AskUserQuestion tool in Claude Code slash commands and are recommended in interactive-commands.md, a reference of the plugin-dev plugin's command-development skill in anthropics/claude-plugins-official.